**If the Claude API can pause a response and continue it later, surely the pause means extra data is retained. Doesn't that conflict with zero data retention?**

It doesn't. Under zero data retention (ZDR), a pause in Resumable Messages adds no retention, and the reason is who keeps the token. With this beta feature, the API pauses a long assistant turn and returns a resumption token to your application. You hold that token, and to continue you send it back along with the complete content blocks.

Since the client is the holder, pausing adds nothing to what is retained under ZDR. Resumable Messages are ZDR-eligible, though any data retention requirements of the model you use remain in force.